After reorganizing the notes of a community-theater scheduling agent, a developer spots that the costume count is still wrong. He had told the job to "fix the count in the costumes section," and the number did not move.

The job was a dream, a Claude Managed Agents feature in research preview on the Claude API that produces a new memory store from an existing one plus past session transcripts. Its pipeline performs a synthesis pass over those inputs. It does not act as an editor on the store's text, so `instructions` aimed at particular lines, such as "change sentence X to Y" or "fix the count in section Z," generally change nothing. That field is meant for broad guidance like focus areas. To correct the costume count, he should edit that individual memory with the Memory Stores API, directly on the dream's output store.